# Background processes started by a spawn-runner hook

Claude Code's self-hosted environments, in public beta on Team and Enterprise plans, can start runners on demand. A runner is the process that executes cloud sessions on your infrastructure. An orchestrator receives each spawn request and runs your `spawn-runner` hook to get a runner started. Some hooks launch a process in the background and exit, and that process keeps writing to the hook's stdout and stderr unless the hook sends its output elsewhere.

The remedy is a redirect to a file that the hook's user is able to create. It belongs on the command that starts the process, before the `&`:

```bash
your-background-command >> "$HOME/claude-runner.log" 2>&1 &
```

Leaving the redirect out has two consequences. About a second after the hook exits, the orchestrator notices the open streams and logs `exited, but a process it started still has the hook's stdout or stderr open`. It then records at most 64 KB more of the output, tagged `[runner:hook:spawn-runner:after-exit jti=<order id>]`, and discards anything beyond that. Later, when the orchestrator itself exits, the background process's writes to those streams fail.

Versions before v2.1.305 handled the case differently. The hook still reached `--hook-timeout` even though it had exited, as long as its process held either stream open. A failed session's spawn error in the **Activity** tab read `spawn-runner hook timed out after 60000ms`, or showed the last lines of the hook's stderr. The orchestrator log read `timed out after 60000ms, sending SIGTERM to process tree`.

One case needs extra thought: the backgrounded process may be the runner itself. A runner that the hook starts directly runs its sessions on the orchestrator host, and that host holds the environment secret.